An office manager on a Claude Enterprise plan wants all staff to read a chat about the new desk-booking process, and typing two hundred email addresses isn't appealing.

On Claude Team and Enterprise plans, the share dialog has a General access area. Choosing "Anyone at [your organization]" there lets any signed-in member with the link view the chat.

That choice depends on an admin setting called Share chats with everyone in your organization, which is on by default. If an admin has turned it off, members can share only with specific people and groups. Existing shares are affected as well: a chat already shared with everyone opens only for the people and groups it was shared with, until the setting is turned back on. If colleagues suddenly can't open the office manager's link, that setting is worth asking an admin about.